**Q: I'd like two separate Discord bots hooked up to Claude Code on the same computer, each with its own token and its own list of people allowed to talk to it. Can the Discord plugin handle that?**

Yes. The Discord plugin for Claude Code, from Anthropic's `claude-plugins-official` repository, supports running multiple bots on one machine through `DISCORD_STATE_DIR`. Point `DISCORD_STATE_DIR` at a different directory for each instance. With a directory per instance, the bots can use different tokens and keep separate allowlists. For your case, that means two directories, one for each bot.